**Our observability tool isn't among Anthropic's partners. Are we locked out of Claude tracing?**

No, provided that your tool accepts the OpenTelemetry Protocol (OTLP). OpenTelemetry (OTel) is a vendor-neutral standard, and the traces that the Claude API and the Anthropic SDK produce with it can go to any platform that takes OTLP data. Anthropic names partners such as Datadog, Honeycomb, and Langfuse, but that list gives examples of destinations and doesn't restrict your choice.

So the thing to check with your vendor is OTLP support. If it's there, you can set up SDK tracing by registering a tracer provider in your code, or set up API tracing by adding a destination in the Claude Console or with the Admin API. You can also run both.